**Q: I thought accept edits mode in Claude Code let file moves through without asking. My scheduled job renames files with `mv`, and after an update it needs permission. What happened?**

The behavior changed in Claude Code 2.1.340 on December 8, 2026. That release made accept edits mode ask before every `mv` command. For headless, background and scheduled runs in that mode, this means you need an allow rule, a permission rule that lets the command run. An example rule is:

```
Bash(mv *)
```

Add a rule like this for your scheduled job if it should keep moving files in accept edits mode.